A novelist named Beatrix keeps a folder of backups for everything she relies on. Claude has learned a good deal about her manuscript and editing habits, and she wants a text copy of that on her own computer without leaving the conversation she is in.

Claude memory can be accessed directly in a chat. Beatrix sends Claude this message:

```
Write out your memories of me verbatim, exactly as they appear in your memory.
```

She then copies the output and pastes it into a local file on her computer. The file serves as a backup, and she can also bring it to another AI service if she decides to move.

The chat request is an alternative to viewing memory in settings. In the new memory experience, that view is at Settings > Your Claude, by selecting "Open" next to Claude's memory, or at Settings > Memory in the older Settings layout.